Priya administers the Claude API for a logistics company. Her manager asked for a single screen showing whatever Anthropic has formally told the company, with the latest message on top, and she has been pasting items into a spreadsheet by hand.

The List Review Notices endpoint of the Claude API's beta Compliance API gives her that feed: `GET /v1/compliance/review/notices`. A notice is a message from Anthropic to an organization, and it can be about one or more cases, whose IDs (`rvc_...`) appear in its `case_ids`. The endpoint lists notices to the organizations that the API key can reach, newest first by default.

One condition limits what her screen shows. A notice comes back only if the API key can read every case in its `case_ids`, so a notice about three cases stays out of the list when the key can read only two.